Before a weekend hackathon, Wei has already settled on what his project is called and would rather not be asked about it again. The `/new-sdk-app` command, which sets up Claude Agent SDK applications and ships in the agent-sdk-dev plugin of Anthropic's claude-plugins-official repository, lets him skip that step. When `$ARGUMENTS`, the text typed after the command, is provided, Claude uses it as the project name and does not ask the project name question.

```bash
/new-sdk-app customer-support-agent
```

A second shortcut follows from the first. The question about agent type, normally asked third, is skipped if the project name was sufficiently detailed. Wei's choice of name therefore affects how many questions he sees. With a name that lacks that detail, Claude still asks, "What kind of agent are you building?"